**Everything is on until you say otherwise**

Attach a toolset to a Claude Managed Agents (beta) agent and the agent receives all of it: eight built-in tools from `agent_toolset_20260401`, or the full list that an MCP server exposes. To shrink that, first drop any MCP server the agent has no use for. Then, on each remaining toolset, disable tools by default and enable the required ones by name, which also means a tool introduced later by an MCP server stays off. The field to set to `false` is `default_config.enabled`, spelled `defaultConfig.enabled` in the Java and PHP SDKs and `DefaultConfig.Enabled` in C# and Go.

```python
"default_config": {"enabled": False}
```